A researcher at an architecture studio notices something odd in Claude Desktop on third-party (3P): a lookup returns a list of articles on building materials, yet the agent can't open the pages it found. Her administrator had listed only a few hosts in `allowedEgressHosts`, the egress allowlist, and expected that list to govern lookups too.

The setting treats the two tools differently. `allowedEgressHosts` doesn't limit web search, whether the inference provider runs it or the built-in `websearch` server does, so results can come back from hosts that aren't listed. Web Fetch, which retrieves the contents of a specific URL, does depend on the allowlist.

To let the agent fetch pages that it finds, the administrator has two choices: add those pages' hosts to `allowedEgressHosts`, or open public pages to Web Fetch.